The second chunk of a streamed reply reveals which Claude API streaming format is in play. If `" Hello"` is followed by `" Hello my"`, the text is cumulative, as in the original format. If it is followed by `" my"`, the completion is incremental. The newer format also sends every server-sent event (SSE) as a named event rather than a data-only one, and it omits `data: [DONE]`, which was unnecessary. All of this arrived in API version `2023-06-01`.